**Q:** Want 15-minute intervals from `/v1/organizations/usage_report/messages`. Does `bucket_width=15m` work?

**A:** That isn't one of the available values. The usage endpoint of Claude's legacy Usage and Cost API aggregates data into time buckets, meaning fixed intervals, and the `bucket_width` query parameter takes one of three: `1m` for a minute, `1h` for an hour, or `1d` for a day. For a 15-minute chart, request minute buckets and sum them in your own code:

```bash
curl "https://api.anthropic.com/v1/organizations/usage_report/messages?\
starting_at=2025-01-15T00:00:00Z&\
ending_at=2025-01-15T01:00:00Z&\
bucket_width=1m" \
  -H "anthropic-version: 2026-10-21" \
  -H "x-api-key: $ANTHROPIC_ADMIN_KEY"
```

The endpoint serves Claude Console organizations and needs an Admin API credential. New integrations should use the beta Usage and Cost Analytics API.